Renata, a QA engineer, cleared every Ctrl+X sequence from Claude Code's chat input, yet Ctrl+X still waits for a second key while a task runs or a side pane has focus.

Other contexts of Claude Code keybindings define their own chords, meaning multi-keystroke sequences, and a chord in any active context keeps its prefix reserved. Outside `Chat`, the default `ctrl+x` chords are:

- `Task`: `ctrl+x ctrl+b`
- `PermissionPrompt`: `ctrl+x r` (v2.1.335 or later), `ctrl+x ctrl+r` (v2.1.337 or later), `ctrl+x y` and `ctrl+x o` (v2.1.345 or later)
- `DiffPanel`: `ctrl+x b` (v2.1.260 or later)
- `Pane`: `ctrl+x left`, `ctrl+x right`, `ctrl+x up`, `ctrl+x down`, `ctrl+x x`
- `PaneField`: `ctrl+x x`

Renata sets each to `null` in `~/.claude/keybindings.json`, inside a block for the context that defines it. Because `ctrl+x x` is defined in both `Pane` and `PaneField`, she unbinds it twice.